**`execute_research_tool`: dispatch and error strings**

`execute_research_tool` is the Python tool executor in the Claude Cookbook context engineering example (March 20, 2026) for the Claude API. It branches on the tool name and reports problems as result strings instead of raising exceptions. `CORPUS` is the dict that maps document paths to their content. The three error returns are:

```python
# search_files with an empty query
return "Error: query is required."

# read_file with a path that is not in CORPUS
return f"Error: '{path}' not found. Available: {', '.join(CORPUS.keys())}"

# a tool name that matches no branch
return f"Error: unknown tool '{name}'"
```